Mei is building an internal dashboard that shows who has been given access to the Plugins her coworkers own. Her draft has a table keyed on a unique identifier for each grant, and an edit button on every row.

Both parts of that design need to change. In the Claude API, each grant is a `PluginShare` object, which represents one share that the owner of a member-owned Plugin has given. Shares have no ID of their own, so her table has no share ID to use as its key. They are also read-only in this API, so the edit button has nothing to call.

What her dashboard can do is read and display them, using List Plugin Shares:

```
GET /v1/organizations/plugins/{plugin_id}/shares
```